**Q: Every AWS setting in Claude Desktop on 3P starts with `inferenceBedrock`, right? I can't find Workspace ID there.**

Not every one does. Claude Desktop on 3P (third-party) also has three Connection keys with the prefix `inferenceAnthropicAws`, and they are separate from the `inferenceBedrock*` family. Workspace ID is among them:

- `inferenceAnthropicAwsRegion` (Workspace region)
- `inferenceAnthropicAwsWorkspaceId` (Workspace ID)
- `inferenceAnthropicAwsApiKey` (AWS API key)

Some labels look alike across the two families. Workspace region is a different key from AWS region (`inferenceBedrockRegion`), and AWS API key is different from AWS bearer token (`inferenceBedrockBearerToken`). The region and workspace ID keys carry the Admin Console badge, but `inferenceAnthropicAwsApiKey` doesn't.